A contractor building a chargeback tool for a grocery cooperative needs credentials. Someone at the cooperative's parent organization offers the analytics key that they already have, and the contractor wonders whether it will do for splitting Claude Enterprise spend by cost code.

It won't. A parent organization's key can't report by project tag, the label on a claude.ai project that pairs a key such as `cost_code` with a value such as `CC-4410`.

The Usage and Cost Analytics API needs an Analytics API key with the `read:analytics` scope for this report. The organization's primary owner turns on the Analytics API and then creates the key, so that is the person to ask. In Python, the key can be placed in the `ANTHROPIC_API_KEY` environment variable for `anthropic.Anthropic()` to read. Reports by project tag are in beta, with the header `analytics-usage-cost-2026-08-24`.